The Common Room plugin's `Me` context guide ties the framing of Claude's outputs to the user's Persona in Common Room, which is part of the profile that the `Me` object returns for the currently authenticated user. Outputs for a CSM (Customer Success Manager) should focus on health, retention, expansion and champion engagement. Outputs for a Manager, Director or VP should focus on team-level trends, not individual outreach.